A logistics company lets Claude query its internal shipment tracker, a Model Context Protocol (MCP) server reached through an MCP tunnel in Claude Enterprise. After a network change, tool calls fail, yet the developer can still reach the tracker from a laptop.

The tunnel's proxy log shows `upstream connection failed`. That message, like `DNS lookup failed`, calls for checks made from the proxy's own pod or container, so the laptop test is in the wrong place. From inside that pod or container, the developer looks at three things:

1. The host and port of the route, which is the entry that points a name at the MCP server's internal URL.
2. DNS for that host.
3. Any firewall or network policy between the proxy and the tracker.

The same checks apply to either log message.